**Q: What base URL and headers do Confluence Cloud REST calls need?**

According to the `confluence-api` skill reference in Anthropic's `claude-tag-plugins` repository, every request goes to `${CONFLUENCE_BASE}`. That variable stands for your site's `/wiki` root, for example `https://your-domain.atlassian.net/wiki`. The headers are:

```
Authorization: Basic <base64(email:api_token)>      # curl -u handles this
Accept: application/json
Content-Type: application/json                      # on any request with a body
```

Authentication is HTTP Basic, built from your email address and an API token joined by a colon and base64-encoded. With curl, the `-u` option produces that header for you. `Accept: application/json` goes on every request, and `Content-Type: application/json` is added whenever the request carries a body.